# Worked example: planning and running a refactor in Claude Code

Dana uses Claude Code 2.1.2 in the Ghostty terminal, has a claude.ai subscription and wants to restructure a module.

She begins by typing:

```text
/plan
```

Plan mode lets her settle the approach with Claude before edits begin. The `/plan` command arrived in version 2.1.0 (January 7, 2026) as a way to enable plan mode directly from the prompt. No approval dialog appears, because that release also removed the permission prompt for entering plan mode.

While writing her request she uses Shift+Enter, and it works although she has never edited her terminal config. Version 2.1.0 made that key combination work out of the box in iTerm2, WezTerm, Ghostty and Kitty.

Once the plan looks right, Dana presses Shift+Tab. Version 2.1.2 (January 9, 2026) added this shortcut in plan mode to quickly select the "auto-accept edits" option.

Later a bash command and an agent are both running in the foreground, and she wants her prompt back. One press of Ctrl+B sends both to the background. The 2.1.0 release unified backgrounding for bash commands and agents, so the shortcut applied to all running foreground tasks simultaneously.

In the afternoon she needs to continue a remote session. She turns to `/teleport` and `/remote-env`, two slash commands that 2.1.0 added so that claude.ai subscribers could resume and configure remote sessions.